`/claude-api latency-optimize`, typed with nothing after it, investigates without editing. It reads the code that calls the Claude API along with any timing logs, works out where the time goes, and describes two or three changes that fit, each with its risks and what measuring it would take. Followed by a request such as "make it faster", it makes the changes. The exception is a change that costs money, which is proposed with its price until a chosen cost limit covers it.